**The "Enter model name" screen on an `anthropic`-format gateway (Claude for M365)**

On an LLM gateway configured with `gateway_api_format: anthropic`, the "Enter model name" screen in the Claude for M365 Office add-ins has two causes. Either the gateway's `GET /v1/models` response lists no Claude models, or the add-in's test requests to the listed models failed. In both cases the screen says that it could not retrieve the model list. When the list contains no Claude models, the IT team can correct the list or give the user a model ID to type in.